Caption text has to become UTF-8 before the Zoom plugin's Windows Meeting SDK captions example prints it with `std::cout`, and the conversion is written manually. Each `wchar_t` under 0x80 is copied as a single byte. One under 0x800 becomes a lead byte built on `0xC0` plus a continuation byte built on `0x80`. Anything else becomes a `0xE0` lead byte followed by two `0x80` continuation bytes holding 6 bits each. The private member function that applies these rules is `wstringToUtf8`.

```cpp
std::string wstringToUtf8(const std::wstring& wstr);
```